A customer who finds a sweater online usually has to run more searches for the pants and shoes to wear with it, because online shopping tends to happen one product at a time. J.Crew set out to change that pattern. Its answer, launched on JCrew.com on November 12, 2026, was a Claude-based AI stylist that recommends whole outfits, named Style Advisor.